A credit analyst adds a block of borrowing ratios to the bottom of a model. One company holds more cash than debt, and she is unsure how to display that or how to set the block apart.

The 3-statement-model skill in Anthropic's anthropics/financial-services repository specifies the format for credit metrics. Leverage multiples take 1 decimal with an "x" suffix, such as 2.5x. Percentages take 1 decimal with a "%" suffix. Negative Net Debt goes in parentheses, and that presentation indicates a net cash position. The block opens with a bold section header reading "CREDIT METRICS", and a thin border runs above it as a separator line.

She adds the border and header, applies the suffixes, and shows the cash-rich company's Net Debt in parentheses.